Enterprise Frontier Safeguards (EFS), Anthropic's misuse detection offering for business customers, comes with a guarantee that Anthropic never trains on customer data. Under EFS, a customer's inputs and outputs have a single use, which is automated safety monitoring, the layer that looks for misuse across many requests. They are never used for model training or for classifier training.